# Symptom Guide: The Interface Looks Idle While Claude Opus 5.6 Works

**Symptom: the reasoning panel stays empty, then fills all at once.**
The request sets `display: "summarized"`, which returns summaries of the model's thinking. Claude Opus 5.5 streams a summary as the reasoning happens. Claude Opus 5.6 delivers each summary only once the reasoning has finished, and the remainder of the response streams as before. Show a progress indicator during the gap.

**Symptom: the client disconnects during the gap.**
About once a second while the model thinks, the API emits an empty `thinking_delta` event. A client that resets its idle timeout only on visible text will miss these. Reset the timer on every event.

**Symptom: the amount of thinking changed at an unchanged effort level.**
Both models offer the same five effort levels and default to `medium`, yet a given level doesn't produce equal thinking on Claude Opus 5.6 and Claude Opus 5.5. Begin at `medium` and try several levels against your own tasks.

**Symptom: tools run before the user sees a plan.**
In agentic coding, Claude Opus 5.6 might begin calling tools without first saying what it intends to do. If users need the plan up front, prompt for progress updates. Introduce the prompt in new conversations so that earlier turns stay unedited.

**Symptom: the request returns an error with `speed: "fast"` set.**
That setting asks for fast mode. When fast mode isn't available for a Claude Opus 5.6 request, the setting causes an error. Check fast mode availability before switching from Claude Opus 5.5, and update the requests that ask for it.